**Are Claude Console organizations part of the compliance listing?**

They are, provided the Compliance Access Key covers them. Claude Console organizations and claude.ai organizations come back in one `data` array, the earliest created first, and every entry has a `uuid`, a `name`, a `created_at` timestamp, and an `organization_type`. The `limit` and `page` query parameters control paging. The Claude Compliance API call that produces this array is List organizations, `GET /v1/compliance/organizations`.